The rollback plan for a car-rental booking assistant reads: "Try our own encryption key on the production workspace for a month. If we don't like it, switch storage back off." The developer who wrote it wants to confirm that the last step will work on Claude Platform.

It won't. Once a key from customer-managed encryption keys (CMEK) is attached to a Claude Platform workspace, data retention can't be turned off for that workspace. The way back to a workspace that doesn't retain data has two steps:

1. Create a new workspace.
2. Move the traffic to it.

The plan's final line should say that the booking assistant's requests will move to a newly created workspace, and the developer should budget time for that move before attaching the key to production.